**Q: If I pay a supplier a deposit up front, that's simply an expense on the day I pay it, right? I'd expect ap-processor to treat it that way.**

It is told not to. The ap-processor skill in Anthropic's small-business plugin has coding rules saying that a deposit or prepayment to a vendor is coded as prepaid or vendor deposit, not as an expense. The rules give two reasons: expensing a deposit understates the month, and it double-counts on delivery. Deposits and prepayments are listed among the categories that routinely go wrong when bills are assigned to accounts, which is why the skill spells out the treatment for Claude.